**Q: We want to tweak output settings partway through a conversation on the Claude beta Messages API. Can a system message carry its own output config, including the format?**

Partly. An input message with `role:"system"` can carry per-message output configuration, defined by `BetaSystemMessageOutputConfig`, and its fields apply per turn. The exception is `format`, which remains top-level only, so a system message cannot set it.

Two validation rules apply. An empty `{}` is accepted as the config on a message that carries content. A message that has neither content nor any `output_config` fields is rejected. So a system message with text and an empty config passes, while one with no content and an empty config does not.